A news-digest service is trimming its AWS account, and an administrator disables several encryption keys that seem idle. Soon afterwards, new objects stop appearing under `slab/` in the Amazon S3 bucket that Anthropic writes to.

One of those keys was the bucket's KMS key. The bucket is customer-owned storage for Enterprise Frontier Safeguards (EFS), which is in beta on Claude Platform, and disabling its KMS key or scheduling the key's deletion makes both writes to the bucket and reads from it start to fail. For a disabled key the repair is simple: enable it again. The rule applies for as long as the bucket is kept, including when no workspace uses it any more, so the key belongs on the cleanup exclusion list. If writes failed for more than about an hour, tell the Anthropic account team.